**Q: My city already has a Claude Community Ambassador, and I'm nowhere near a big US tech hub. Can I still apply?**

Yes on both counts. The Claude Community Ambassadors program is global, and Anthropic says Ambassadors can come from any background and from anywhere in the world. Anthropic also says it actively prioritizes geographic diversity, so being outside a major tech hub isn't a barrier. An existing Ambassador in your city doesn't close the door either: multiple Ambassadors can operate in the same city, and Anthropic says several from one city are welcome.